**`requiredMinimumVersion`**

`requiredMinimumVersion` is a managed setting for Claude Code that names the oldest version an organization allows to start. A copy that is older than this value exits at startup and tells the user to update through the organization's approved method. Since the check happens at startup only, a session that is already running carries on. The key requires Claude Code v2.1.163 or later.